Knitters using a pattern-resizing app complain that the harder sweater conversions end before the sleeve instructions appear. The app runs Claude Opus 5.6 with adaptive thinking, the mode in which Claude determines how much to reason, and the truncated Claude API responses carry `stop_reason: "max_tokens"`.

The `max_tokens` value caps a request's total output, thinking and response text together. Claude reasons more on complex queries and at higher effort, which can leave too little room for the pattern itself.

Either of two changes addresses it. The developer can raise `max_tokens` so that both parts fit, or lower `output_config.effort` so that Claude thinks less. Effort guides thinking depth but does not guarantee a token count, so `max_tokens` remains the hard ceiling. A manual `budget_tokens` value is no remedy: Claude 4.7 and later models reject it with a 400 error.